Attaching a Google Cloud Storage bucket to a workspace, or detaching it, needs one manual step in SDK code for Claude Platform's Enterprise Frontier Safeguards beta: handing the SDK the beta value `efs-2026-10-01`. The Python, TypeScript, C#, Go, Java, PHP, Ruby and Rust SDKs fill in `anthropic-beta` on External Storage calls, which act on Anthropic's record of the bucket. They leave it out of Admin API workspace requests that set `inference_data_privacy`.